Priya runs an on-call rotation, and her runbook has a paragraph telling engineers to open Claude Desktop, find the SSH option and type the build server's name. At 3 a.m., people mistype it. She wants one thing to click.

Claude Desktop supports SSH links for this. An SSH session runs Claude Code on a remote machine, and an SSH link opens Desktop's page for starting a new session on an SSH host. The link is a `claude://code/new` link with the `ssh_host` parameter set to the host:

```text
claude://code/new?ssh_host=build.example.com
```

Priya pastes that into the runbook in place of the paragraph. SSH links require Claude Desktop v2.110.0 or later, so her engineers need at least that version. Desktop asks each engineer to confirm before it selects the connection.